# Prediction versus computation: why Claude often says 7

One aim of AI Fluency for Scientists, a beta course on Claude Academy, is to teach learners to ask for answers they can check, with the code, assumptions and sources shown. Its other two aims are getting help with sensitive data without sharing that data, and handing off a whole workflow while testing whether the result deserves trust. The lesson on checkable answers begins with a small puzzle about randomness.

As the course explains it, an AI produces an answer from statistical probabilities. That mechanism is powerful, but it has limits. Consider this prompt, sent to Claude in a new chat on claude.ai:

```
Pick a random number between 1 and 10.
```

A random number generator would return each number about 10% of the time. People have favorites, and 7 is the most common: in Kubovy and Psotka (1976), who asked 558 people for the first digit that came to mind, about 28% chose it. An AI learned from human writing and gives the most likely answer, so it often replies 7.

A different wording in another new chat changes the process:

```
Make a small random number generator and use it to pick a random number between 1 and 10.
```

Here Claude stops predicting the likeliest reply. It writes a short program, executes it and reports the output, and the number really is random.

The two prompts ask for the same thing, yet Claude reaches its answer by different routes. The course generalizes from this: phrasing determines how the AI arrives at an answer, so a question that matters should be put in a form that exposes the underlying assumptions and lets the asker validate the path taken.